**Q: One of our biggest supporters just moved to a new company. I figure Common Room's outreach guidance would have me congratulate her before talking business. Correct?**

That's correct. The formats guide in the Common Room plugin's compose-outreach skill has a row in its tone table for this situation, labeled "Champion job change". It applies when a champion, a supporter like the one you describe, takes a new role. The tone it calls for is "Warm, congratulatory". The approach it gives is "Celebrate them, then gently explore new opportunity", so the order matters: the congratulations come first, and the new opportunity is raised afterward and gently.